**Why a borrowed speedup number may be wrong**

A team on Claude Platform wants everyday tasks, not only the outliers, to finish sooner, and it copies a documented improvement figure into its plan. The team's prompt, however, puts the added text somewhere other than where the measurement put it. That difference alone means the figure doesn't carry over. The changes in question are telling the model that time matters and showing it the elapsed time, a pair aimed at the typical task whose published numbers are tied to the measured placement.